**Working with stream ingestions in Zoom Video SDK**

To see the streaming ingestions of one Zoom Video SDK session, call `GET /videosdk/sessions/{sessionId}/stream_ingestions` (`Listsessionstreamingingestions`). Creating an ingestion needs no session ID in the path: it is `POST /videosdk/stream_ingestions` (`Createastreamingestion`), and GET on that path lists ingestions. Reading, updating and deleting one uses GET, PATCH and DELETE on `/videosdk/stream_ingestions/{streamId}`. The partner-built Zoom plugin's reference counts all six operations under the Sessions tag.